Get a Model is a method in the beta part of the Claude API reference. It is called as `GET /v1/models/{model_id}`, and it returns information about one specific model: the one named by the `{model_id}` segment of the path. On the Claude API host, the full URL looks like this:

```
https://api.anthropic.com/v1/models/$MODEL_ID
```

The HTTP verb is GET, and the model to look up is given in the URL path. A successful call returns a `BetaModelInfo` object describing that single model.